To react to a slash command, a button click or a posted channel message, a Zoom app can use the shortcuts `onSlashCommand`, `onButtonClick` and `onChannelMessagePosted`, provided they are available. The general-purpose route is to pass an event name and a handler function to the generic listener:

```ts
webEventConsumer.event("event_name", handler)
```

Both styles of listener registration belong to Zoom Rivet and are described in the Zoom plugin's rivet-sdk skill in anthropics/knowledge-work-plugins.